`try`/`except` around tool execution is the Python pattern for reporting a failed tool call to Claude in a hand-written Claude API loop. The `except` branch builds a `tool_result` block whose `content` is the exception text and whose `is_error` key is `True`, so the loop carries on instead of crashing. Here `block` is the `tool_use` block being answered and `run_tool` is the application's own function that executes it:

```python
try:
    result = run_tool(block.name, block.input)
    tool_results.append(
        {
            "type": "tool_result",
            "tool_use_id": block.id,
            "content": json.dumps(result),
        }
    )
except Exception as exc:
    tool_results.append(
        {
            "type": "tool_result",
            "tool_use_id": block.id,
            "content": str(exc),
            "is_error": True,
        }
    )
```